# How to Prepare a Zoom Team Chat or Chatbot App for Production

These steps follow the Team Chat / Chatbot deployment guide that ships in the team-chat skill of the partner-built Zoom plugin, a Claude plugin kept in Anthropic's knowledge-work-plugins repository on GitHub.

**Step 1: Check the repository for secrets.** The guide treats this as a basic requirement and names four values that must stay out of the repo:

```
ZOOM_CLIENT_ID
ZOOM_CLIENT_SECRET
ZOOM_BOT_JID
ZOOM_SECRET_TOKEN
```

The last two carry chatbot labels. `ZOOM_BOT_JID` is marked for chatbots, and `ZOOM_SECRET_TOKEN` is marked for chatbot verification.

**Step 2: Place a reverse proxy in front of the app.** A reverse proxy receives outside traffic and passes it along to the application. The guide recommends one for production so that it can handle TLS termination, meaning that the encrypted HTTPS connection ends at the proxy.

**Step 3: Set up a persistent store.** Persistent storage keeps its data after the application process stops or restarts. The guide recommends it for three kinds of data:

- OAuth tokens, which belong to the Team Chat API.
- Installation state, which belongs to the Chatbot API.
- Idempotency keys for webhooks. A webhook is a request that Zoom sends to the app's endpoint, and an idempotency key is an identifier that lets the app recognize one it has already handled, so that double-processing is avoided.

Step 1 is a basic requirement in the guide, while steps 2 and 3 come from its recommended production setup.